Worried about races, a developer of an event ticketing help bot designs a handler that sleeps before looking up a user, then replays "opened" and "ended" notices in arrival order to work out the user's standing.

Neither step fits how user profile events work in organization webhooks, a beta feature on the Claude API. Anthropic sends an event only after the profile shows the change, so the retrieved profile shows that change or a later one, and the sleep adds nothing. Events might arrive late or out of order, which makes the replay unreliable.

For both `user_profile.enforcement_action_opened` and `user_profile.enforcement_action_resolved`, the handler should call `GET /v1/user_profiles/{id}` with the event's `data.id` and act on the profile's current `enforcement_status` and `enforcement_actions`. A `404` means the profile was deleted. Delivery isn't live, so Anthropic doesn't send these events, and the handler is built from the documented format.